Six months after release, Jonas has added several features to his Claude Code plugin for a marketing agency, and its code has moved to a new Git address. The manifest, `plugin.json`, still describes the first release.

The maintenance advice in the plugin-structure skill's manifest reference (plugin-dev plugin, anthropics/claude-plugins-official) covers his case in five points. Bump the version on changes, following semantic versioning: in MAJOR.MINOR.PATCH, MAJOR marks breaking changes, MINOR marks backward-compatible new functionality, and PATCH marks backward-compatible bug fixes. Update the keywords so they reflect new functionality. Keep the description current so it matches actual capabilities. Maintain a changelog that tracks version history. Update repository links so the URLs stay current.

If Jonas's additions are backward-compatible, he raises the MINOR number. He then revises `keywords` and `description`, records the release in the changelog, and corrects `repository`.